Two contractors, Femi and Anneke, each want to tune a button visually and paste the result into their work. Femi's project styles everything with Tailwind classes, while Anneke writes her stylesheets by hand.

The Playground plugin for Claude Code, in the GitHub repository anthropics/claude-plugins-official, makes playgrounds: single HTML files with controls, a live preview, and a prompt output that the user copies back into Claude. The design-playground template in its playground skill tells Claude to match the prompt output to the user's styling approach. The wording is: "If the user is working in Tailwind, suggest Tailwind classes. If raw CSS, use CSS properties." Under that instruction, Femi's prompt should suggest Tailwind classes, and Anneke's should use CSS properties such as border-radius and box-shadow. The rule depends on what the user is working in, so each can say so when requesting the playground.